Get Session Thread, in the Claude API's Managed Agents beta, shows an example thread whose `type` is `session_thread` and whose `status` is `idle`. Its `id` begins with `sthr_` and its `session_id` begins with `sesn_`. Three fields are `null` in this example: `archived_at`, `parent_thread_id` and `workflow_run_id`. An excerpt:

```json
{
  "id": "sthr_011CZkZVWa6oJjw1rgXZpnBt",
  "archived_at": null,
  "parent_thread_id": null,
  "session_id": "sesn_011CZkZAtmR3yMPDzynEDxu7",
  "status": "idle",
  "type": "session_thread",
  "workflow_run_id": null
}
```